A support-tools developer whose team already works in AWS wants a Claude model trained on her own example conversations and doesn't know where to begin. The fitting route is finetuning on Amazon Bedrock, which the Claude Cookbook covered in "Finetuning Claude 3 Haiku on Bedrock", a tutorial published on August 19, 2024 about adapting the model to custom tasks.

The tutorial works in Python with the `boto3` library:

```
%pip install boto3
```

```python
import boto3
```

The work then runs in four stages. She prepares a JSONL dataset, meaning a file with one JSON object on each line. She uploads that file to Amazon S3. She launches a finetuning job through Bedrock. Finally, she hosts the finetuned model with Provisioned Throughput in Amazon Bedrock and invokes it through the Bedrock API.